**How do I get the committed copy of `CLAUDE.md` into Python so I can compare its Claude token count with what's on disk now? I'd prefer not to check out the old version.**

No checkout is needed: `git show HEAD:CLAUDE.md`, run through `subprocess`, returns the last committed text. Read the working copy normally and count both with the Anthropic Python SDK:

```python
from anthropic import Anthropic
import subprocess

client = Anthropic()
def count(text: str) -> int:
    return client.messages.count_tokens(
        model="claude-opus-5-6",
        messages=[{"role": "user", "content": text}],
    ).input_tokens

before = subprocess.check_output(["git", "show", "HEAD:CLAUDE.md"], text=True)
after = open("CLAUDE.md").read()
print(count(after) - count(before))
```

The `count` helper runs once per version because the Claude API's `count_tokens` endpoint is stateless. A negative number means your edits shrank the file. Replace `claude-opus-5-6` if you run inference on another model, as counts are model-specific.